**Demo tomorrow: need a short script that labels reasoning and answer**

*Q: Could someone share a Python program that streams Claude's reasoning summary, then the reply, with a tag above each part?*

This one uses the Anthropic Python SDK with Claude Opus 5.6. It prints a label as each block starts and writes out both kinds of delta:

```python
import anthropic

client = anthropic.Anthropic()
prompt = "Is a 25% discount or a $15 coupon better applied first on a $120 jacket?"

with client.messages.stream(
    model="claude-opus-5-6",
    max_tokens=16000,
    thinking={"type": "adaptive", "display": "summarized"},
    messages=[{"role": "user", "content": prompt}],
) as stream:
    for event in stream:
        match event.type:
            case "content_block_start":
                print(f"\n[{event.content_block.type}]")
            case "content_block_delta":
                delta = event.delta
                match delta.type:
                    case "thinking_delta":
                        print(delta.thinking, end="", flush=True)
                    case "text_delta":
                        print(delta.text, end="", flush=True)
```

For the demo, expect a pause: Claude Opus 5.6 sends its summary after the reasoning ends. Claude may also skip thinking, in which case only `[text]` appears.